**Is there some way to get flashcards out of my notes without leaving Claude?**

Yes. Quizlet is a plugin listed in the Claude marketplace, with the tagline "Flashcards, instantly". It turns any prompt, file or set of notes into flashcards right inside Claude, so your notes are one of three kinds of starting material, alongside an ordinary prompt or a file. According to Quizlet's listing, you ask for a flashcard set (a group of cards on one subject) on any topic, and Quizlet handles the rest. The listing page carries an "Add to Claude" link for the plugin.